**Sending `tool_reference` blocks as a late result**

*Can I acknowledge a custom tool search call with a running result, then deliver the `tool_reference` blocks when the search completes? Maybe with a short text note attached?*

Neither part works. With async tools on the Messages API, a call whose result has `tool_reference` blocks can't be async, and custom tool search is the typical case. Skip the running result (the `tool_result` with `status: "running"`) for this call entirely.

Let the search finish first. Then answer the call once, with a final result, which is a `tool_result` block without `status: "running"`. That result contains only the `tool_reference` blocks, so leave the text note out. Other custom tools that the request defines can still be async on Claude Opus 4.8 and newer models.